`high` effort balances token usage and intelligence on Claude Opus 4.8. It is one level of the effort parameter, which lets a developer trade capability for faster speed and lower costs. Its main role is as a minimum: most intelligence-sensitive use cases should run at `high` or above, not at the `medium` or `low` levels beneath it.